A budget controller at a logistics firm spends her mornings talking through quarterly plans with Claude. Whenever a question turns to actual numbers, she has to switch to her company's planning software, look the figure up, and carry it back to the conversation. She wants the numbers and the discussion in one place.

Her company keeps its planning data in Pigment, and the Claude marketplace lists a connector for it. The connector, called Pigment, carries the tagline "Analyze business data." It lets users analyze data from their Pigment workspace without leaving Claude, which removes the switching she does now. To set it up, she opens the Pigment listing in the Claude marketplace and selects "Add to Claude," a link that opens in a new tab.